**The agent overwrote a good note on Tuesday and I'd like the earlier wording back. The version list shows me IDs and operations, so where's the text?**

The text comes from a second call. With Claude Managed Agents memory stores (beta), fetching a single memory version returns everything the list response has, plus the full `content` body (spelled `Content` in the C# and Go SDKs). Pick the version ID from the list and retrieve it. In Python, with `store` as the memory store:

```python
version = client.beta.memory_stores.memory_versions.retrieve(
    version_id,
    memory_store_id=store.id,
)
print(version.content)
```

No dedicated restore endpoint exists. To roll back, write that content to the memory with `client.beta.memory_stores.memories.update()`, or use `create()` if the memory itself was deleted. This works only while the version is still retained, and past versions might be deleted after 30 days.